Three changes were on the list for a freight-tracking company's release script: ship two branches in one request, cap what the session may spend, and add a second client-run tool for cache purges. The starting point was a working sample.

That sample, the Python tutorial client for async tools in Claude Managed Agents (beta, header `managed-agents-2026-04-01`), runs a slow custom tool in the background while messaging the agent. It was written under three assumptions: exactly one `deploy` call, no budget on the session, and no other call that waits on the client. Each planned change breaks one.

```python
case "agent.custom_tool_use" if event.name == "deploy":
    threading.Thread(target=deploy, args=(event.id, event.input)).start()
    send_message("While that runs, draft the release note.")
```

Here `deploy` runs the tool and returns its result, and `send_message` posts a user message. Two deploy calls would request the note twice. A purge call matches no case and would stay open without a result. Budgets are not handled at all.